**Deciding which work a plant declines in Claude for Manufacturing**

Turning down a job needs a record of what the plant has actually shown it can do, as opposed to what it hopes to do. For that reason Claude is told, during setup, to collect proven rather than aspirational capability, covering the certifications the plant holds, the tolerances it has demonstrated, its size envelope, its processes and its materials. This record is called the capability profile, and it is captured in Step 7 of the `onboarding` skill in the Claude for Manufacturing plugin.